**Does deleting a Claude Managed Agents session just hide it? I'd like to restore it if someone asks.**

No, deletion is permanent. It removes the session's record, its events, and the associated sandbox. If you may need to look back at what happened, archive instead: that blocks new events and keeps the history. In the Python SDK, with Claude Managed Agents in beta, the delete call is:

```python
client.beta.sessions.delete(session.id)
```

You can't delete a session whose status is `running`. Send a `user.interrupt` event by itself, then wait for `idle`. If a workflow run is open, ask the agent to stop its runs with a `user.message` or wait for them to end. Download any files the session produced beforehand, because they are deleted too.